**Q: What changed when Optiver moved to newer Claude models after its first exchange pilot?**

In September, Optiver's team took on more complex connectivity components. It used Claude Code with Claude Fable 5, Fable 5.1 and Opus 5.5, along with skills from Agent Workbench, Optiver's internal AI platform. In that work Claude reduced manual testing, found bugs and read exchanges' developer documentation.

Anthropic's case study on Optiver calls Fable the clearest step up, for two reasons. It kept going when testing hit infrastructure problems, and it followed the team's skills without the heavy harness needed in the May pilot, which had used Claude Opus 4.6 and then Opus 4.7.